An engineer on a grant-finding assistant for nonprofits sees web lookups left hanging in two ways. Sometimes a long search session stops partway, and sometimes Claude asks for the organization's budget from a local function while a page fetch is outstanding. She asks when each hanging lookup actually executes.

The timing is the same for both on the Claude API: the pending server tool runs at the start of the next request. A pending call is a `server_tool_use` block with no matching result block. Only the contents of that next request differ. After `stop_reason` `pause_turn`, it re-sends the assistant content as-is. After `stop_reason` `tool_use`, it also adds a user message with the client `tool_result` blocks. Her code never performs the lookup, but it has to keep the waiting tool in `tools` so that the request is valid.